**Q: Our OAuth library's revoke helper only takes a token, per RFC 7009. Am I missing anything on Claude Platform OAuth?**

You're missing two options. The revocation endpoint in Claude Platform OAuth (beta) follows RFC 7009, token revocation, and it also takes a connection ID or a user profile ID. Send exactly one of `token`, `connection_id`, and `user_profile_id`; none or several returns `invalid_request`.

```http
POST https://auth.claude.com/v1/oauth/revoke
Content-Type: application/json

{
  "client_id": "YOUR_CLIENT_ID",
  "client_assertion_type": "urn:ietf:params:oauth:client-assertion-type:jwt-bearer",
  "client_assertion": "JWT_FROM_YOUR_IDENTITY_PROVIDER",
  "connection_id": "ocon_..."
}
```

A connection is the record of a link to your app, and a user profile stands for one of your customers. If a profile has too many connections for one request, you get `invalid_request`. Some may already have ended, so end the rest by `connection_id`.